**Q: Two quick ones on Claude Code's `/goal`: max length of the condition, and how do I cap the run?**

The condition, which is the text describing when Claude should consider the work complete, can be as long as 4,000 characters. To bound how long the goal runs, write the limit into the condition itself as a turn clause or a time clause, such as `or stop after 20 turns`. Added to a typical goal, it looks like this:

```text
/goal all tests in test/auth pass and the lint step is clean, or stop after 20 turns
```